Dmitri wrote a small script for his accounting firm that prints the month's spend. Run by hand, it clearly prints the text he wants, yet nothing appears above the message box in Claude Desktop. Its last step is a cleanup command that fails, which he had treated as harmless.

The script feeds the status line in Claude Desktop on third-party (3P), the line of organization text shown in the Claude and Code tabs. Searching `main.log` in the device's logs directory for `sessionStatusLine`, he finds `ended with exit code` in an entry that reports the code his program returned. Any code other than 0 hides the status line, even if the program printed a line first, and the user sees no error. Dmitri changes the script so that a successful run exits with 0, then restarts Claude Desktop. The next successful run brings the line back.